Slack Connect channels, which are channels shared with another company, are handled differently by the Claude app for Claude Tag. Claude answers in such a channel only where it has been turned on by an Owner or a Claude Tag admin of your Claude organization. Even after it is turned on there, Claude works with limited access.